**How an agent obtains a token without a client secret**

Some MCP servers accept only OAuth access tokens. Self-hosted Claude Managed Agents handles these with workload authorization grants: a vault credential of type `wag`, under which the server asks an authorization server for the agent's access token. The operator declares those authorization servers in the settings file, since the key has no environment variable.

```yaml
mcp:
  allowed_hostnames:
    - mcp.example.net
agent_identity:
  issuer: https://agents.example.net
  key_secret: agent-signing-key
  wag:
    authorization_servers:
      - issuer: https://login.example.net
        urls:
          - https://mcp.example.net/inventory
        client_id: inventory-agents
```

All three parts are needed: the agent identity settings, the `mcp.allowed_hostnames` entries, and the list itself. Removing `agent_identity.wag.authorization_servers` stops new `wag` credentials from being accepted and makes calls under stored ones fail.

Inside the entry, `issuer` is required and must repeat the issuer URL from the authorization server's metadata exactly. `client_id` is for authorization servers that need a registered client. The signing key from the agent identity settings proves who the client is, which explains why no secret field exists.

`urls` is the other required field. It holds URL prefixes of the protected MCP servers, compared by whole path segments on the same scheme, host, and port. The prefix above matches `https://mcp.example.net/inventory/v2`, but not `https://mcp.example.net/inventory-admin` or the same path on port 8443. Writing only `https://mcp.example.net` would cover every path.

The example omits the fourth field, `allowed_step_up_scopes`, which like the others has no default. Values listed there go beyond the credential's scope, and an MCP server asks for them with an `insufficient_scope` error. When the authorization server allows it, any MCP server under the entry can add them to any agent's token without human approval.